**A saved Claude Code advisor that is never invoked**

One reason Claude Code may not call an advisor model that was saved earlier is that the settings don't allow that model. The advisor is the second model Claude consults during a task, as part of a deprecated tool. Running `/advisor` and choosing a model that the settings permit makes it usable again. The setting to check is the `availableModels` allowlist, since a saved advisor that it leaves out is not invoked.